**I keep one Claude Code session open all day. Auto-compaction handles the cost, doesn't it?**

Not soon enough to rely on. Long sessions cost more because old context keeps counting toward your usage. Suppose you fix a bug in the morning and then begin an unrelated feature in the same session: Claude re-reads the bug-fix conversation on every turn.

Auto-compaction is the feature that summarizes a session's history. By default, on most current models, it does so once your context nears 400K tokens, and your usage can climb a lot before you get there. Running `/clear` between unrelated tasks stops the new task from paying for the old one's history.